**If I sign in once with the `ant` CLI, do Claude Code and the Claude Agent SDK use that login too, or do they each need their own?**

They normally share it. Claude Code and the Claude Agent SDK resolve profiles the same way `ant` does, where a profile is the stored settings and OAuth tokens that `ant auth login` creates.

One exception needs two conditions together: the `CLAUDE_CONFIG_DIR` environment variable is set, and the directory it points to has a profile of its own. You can recognize such a profile by its name, which is `claude-code-` followed by eight characters. In that case the shared resolution isn't followed. Setting `CLAUDE_CONFIG_DIR` to a directory with no such profile doesn't trigger the exception.